**`httpx-aiohttp`: when the pin can go**

`httpx-aiohttp` may be listed in a 0.x project solely to make `DefaultAioHttpClient()`, the aiohttp-based client of the `anthropic` Python SDK, work. Under version 1.x that reason disappears, because the aiohttp transport ships inside the SDK. The `aiohttp` extra reflects this by installing `aiohttp` and nothing more. Removal applies when supporting `DefaultAioHttpClient()` was the pin's only purpose, so a project should confirm that condition before deleting the line.